Telling a Claude Managed Agents session which memory store to use, how to use it and with what access takes one small JSON object. The kind of resource goes in `type`, the store's ID goes in `memory_store_id`, and the optional `prompt` and `access` fields carry steering text and the access level. Anthropic's "Agents that remember" workshop builds this memory store resource object in a shell variable, with `$MEM` holding the store's ID:

```bash
MEM_RESOURCE='{"type":"memory_store","memory_store_id":"'"$MEM"'","prompt":"Track which CwC sessions I have attended, resource links I mention, and anything I flag to follow up on.","access":"read_write"}'
```